# Annotated response: reading what List chats sends back

Below is one page of results from the Compliance API endpoint `GET https://api.anthropic.com/v1/compliance/apps/chats`, which is available to Claude Enterprise organizations. The cursor values are shortened.

```json
{
  "data": [
    {
      "id": "claude_chat_01H5CWunD7RpVJ5bHa8RCkja",
      "name": "Product Requirements Discussion",
      "created_at": "2026-04-10T08:09:10Z",
      "updated_at": "2026-04-10T09:10:11Z",
      "deleted_at": null,
      "href": "https://claude.ai/chat/abcdef01-2345-6789-abcd-ef0123456789",
      "model": "claude-opus-5-6",
      "organization_uuid": "91012d09-e48b-438e-a489-1bebfd8fa6f9",
      "project_id": null,
      "user": {
        "id": "user_01WxYzAbCdEfGhJkMnPqRsTu",
        "email_address": "user@example.com"
      },
      "tags": { "cost_code": "CC-4410" }
    }
  ],
  "has_more": true,
  "first_id": "eyJrIjog...",
  "last_id": "eyJrIjog..."
}
```

**What is present.** Each entry in `data` identifies the chat, its timestamps, model, organization and user. `href` links to the chat on claude.ai, `project_id` can be null, and `tags` is an object.

**What is absent.** No message text appears, because the list carries metadata only. Content, attached files and inline artifacts (structured documents that Claude generates inside a chat) come from Get chat messages, called once per chat at `/v1/compliance/apps/chats/{chat_id}/messages`.

**Order.** Entries ascend by the `order_by` field, oldest first. That field defaults to `created_at`, and `id` breaks ties. `first_id` and `last_id` are opaque cursors that work together with `has_more`. In an organization-wide query (one without `user_ids[]`), any time filter has to use the field being sorted on, so `updated_at.*` bounds go with `order_by=updated_at` and `created_at.*` bounds with `order_by=created_at`.

**How a deleted chat differs.** Had the user deleted this chat in claude.ai, the entry would still be listed, with a populated `deleted_at` and an empty `name`. Its message content, attached files, tool-generated files and artifacts would be deleted with it, apart from certain documented content that remains after a delete, and its messages would be returned without their content.